Not every Managed Agents value is treated alike when the beta Anthropic Terraform provider writes state. Text that you put in an agent's system prompt is readable there, along with custom tool schemas and memory content, all in plain text. You won't find a vault credential's secret or the GitHub repository token of a deployment. Those two stay out because they're supplied through write-only arguments, whose values go to the API but are never saved in state or plans.